**Q: I assumed PR Steward comes out of each developer's own usage and has some default cap. Is that right?**

Neither part is right. PR Steward's usage is billed by tokens to your organization's usage credits, not to an individual developer's usage. It also has no spend limit of its own until someone sets one, and setting that limit takes an Owner role. The Claude Ship Admin permission is enough to turn PR Steward on, but the spend limit needs an Owner, so involve one if you want a cap. PR Steward, the agent that pushes fixes to GitHub pull requests, is in public beta on Claude Team and Enterprise plans.